Incident response workflows, problem investigation, log analysis, monitoring of applications and infrastructure, and DQL query patterns are the topics handled by one set of skills available to Claude Code users. That set is the Dynatrace observability skills, which come with the Dynatrace plugin listed in the Claude marketplace on claude.com.